A restaurant owner writes that her online menu shows a timeout error. The agent on shift has a feeling he saw something similar last week and does not want two people chasing the same fault.

The ticket-triage skill in Anthropic's customer-support plugin has Claude check for duplicates before creating a new ticket or routing one. There are four checks:

1. Search by symptom, looking for tickets with similar error messages or descriptions.
2. Search by customer, to see whether this customer has an open ticket for the same issue.
3. Search by product area, looking for recent tickets in the same feature area.
4. Check known issues by comparing the report against the documented ones.

For the menu ticket, that means searching the timeout wording, the owner's open tickets, recent menu tickets and the known-issues documentation.